After a customer watches Claude work out a moving quote on screen, the removals firm's Go service has to file the closing reply with the booking. So far it has captured everything printed during the session, including text from before the distance and van-size lookups, and tried to cut out the ending.

The service uses the beta streaming tool runner from the Claude API Go SDK, which builds each message and runs its tool calls. That runner provides `runner.LastMessage()`, called once the `runner.AllStreaming(ctx)` loop has finished:

```go
runner := client.Beta.Messages.NewToolRunnerStreaming(tools, anthropic.BetaToolRunnerParams{BetaMessageNewParams: params, MaxIterations: 5})
for events, err := range runner.AllStreaming(ctx) {
    if err != nil { log.Fatal(err) }
    for event, err := range events {
        if err != nil { log.Fatal(err) }
        fmt.Print(event.Delta.Text)
    }
}
message := runner.LastMessage()
```

The variable `message` now holds the last message, so the text-trimming workaround can be deleted.